**Checking that a Nextflow installation works end to end**

Confirming a Nextflow setup means running a real pipeline and looking at what it produces. The command `nextflow run nf-core/demo -profile test,docker --outdir test_demo` runs the nf-core demo pipeline and writes its output to `test_demo`, and `ls test_demo/` then lists that output. This two-step check is the verification step in the installation guide of the nextflow-development skill, which comes with Anthropic's bio-research plugin in the anthropics/knowledge-work-plugins repository.